Deciding whether a piece of agent logic should live in a tool, in a skill, or in a subagent is a choice among three places to put it. A decision framework for making that choice is what one Code with Claude session sets out to teach. That session, listed on claude.com, is the one about composing multi-agent systems with skills and MCP.